Before writing up forty tables, a finance systems manager wonders what a newcomer should read at the very top of the document. The domain template in the data-context-extractor skill of Anthropic's Data Analyst plugin answers with a Quick Reference section, which opens each reference file for a data domain such as revenue. It has three parts. Business Context is 2-3 sentences explaining what the domain covers and its key concepts. Entity Clarification lists the meanings of an ambiguous term. Standard Filters gives a SQL WHERE clause that queries in the domain should always apply:

```sql
WHERE [STANDARD_FILTER_1]
  AND [STANDARD_FILTER_2]
```

The manager replaces the two bracketed placeholders with the real conditions for revenue queries, under the template's lead-in line "For [domain] queries, always:".